# What is retained when tools run on your side

Moving tool execution onto your own infrastructure leaves the agent itself with Anthropic. That is the arrangement in Claude Managed Agents self-hosted sandboxes: Claude runs on Anthropic's side and requests tool calls, a worker process that you operate performs them, and the results return so the model can continue. The feature is in beta on every model, and both the Claude API and Claude Platform on AWS expose it through the Managed Agents API for all models.

Three endpoints fall under the feature's data handling rules:

* `/v1/agents`
* `/v1/sessions`
* `/v1/environments`

For these endpoints, zero data retention (ZDR) has the status "not eligible." One exception exists, for self-hosted Managed Agents under Legacy ZDR. Note the similar names: a self-hosted sandbox relocates only tool execution, whereas self-hosted Claude Managed Agents means running the whole Managed Agents service on your own infrastructure.

Sessions hold state. Consider one created with the Python SDK against a self-hosted environment, where `agent_id` and `environment_id` identify your agent and environment:

```python
session = client.beta.sessions.create(
    agent=agent_id,
    environment_id=environment_id,
)
```

The transcript of this session persists until you delete it, even though its tool calls execute on your host.

HIPAA status is also "not eligible" for the same three endpoints. That ineligibility is not specific to self-hosted sandboxes, since it extends to every Managed Agents sub-feature.